**Why is `content_scan` null on some plugin versions?**

*Listing versions with the Claude Enterprise Plugins API, I get scan results on some and `null` on others. Is null an error?*

`content_scan: null` just means that version was not scanned. Content scanning is an organization setting in claude.ai. While it is on, newly stored plugin versions are scanned and the result shows up in `content_scan`, though claude.ai exempts some versions. A version stored before your organization turned scanning on is a typical example of a null.

Scanning is also not offered everywhere: organizations that use customer-managed encryption keys or zero data retention don't get it. While scanning is on, a null scan does not withhold the plugin from members, and that version can be made the served version.